Hotel guests' reviews get a draft reply from a .NET service, and its developer has been handed a single token for Amazon Bedrock, with no access key or secret. The Anthropic C# SDK accepts that bearer token in place of AWS credentials. The `Anthropic.Bedrock` namespace provides `AnthropicBedrockApiTokenCredentials`, which holds the token and the region and is passed to `AnthropicBedrockClient`:

```csharp
using Anthropic.Bedrock;
using Anthropic.Models.Messages;

var client = new AnthropicBedrockClient(
    new AnthropicBedrockApiTokenCredentials
    {
        BearerToken = "your-bearer-token",
        Region = "us-west-2",
    }
);

var response = await client.Messages.Create(new MessageCreateParams
{
    Model = "us.anthropic.claude-opus-4-6-v1",
    MaxTokens = 1024,
    Messages = [new() { Role = Role.User, Content = "Reply to: The pool was closed." }],
});
```

The request targets Claude Opus 4.6 on `bedrock-runtime`. Models numbered 4.6 or lower can return a 400 error on Bedrock when sent API version `2026-10-21`, the latest SDK's default, so he pins the last major SDK version before it.